**`PostToolUse` + prompt hook + `ok: false` in Claude Code: what happens?**

By default the turn ends, and the reason the evaluating model gave appears in the chat as a warning line. That applies to a prompt hook (`type: "prompt"`, which asks an LLM for a JSON decision) on the `PostToolUse` event, because `continueOnBlock` defaults to `false`. If you want Claude to receive the feedback and keep going, set `"continueOnBlock": true` on the hook. Claude Code then feeds the reason back to Claude and continues the turn instead of ending it. The model must include `reason` whenever `ok` is `false`, so there is text to display or pass along in either mode.